A lab director at a drug discovery company keeps hearing that competitors have started using advanced AI. Before asking for budget, she wants to know who inside those organizations actually gets the tools and whether anything has come of it.

Anthropic's Enterprise AI Transformation Guide for Life Sciences addresses both points in its opening sentence. It says that life sciences organizations "are putting frontier AI into the hands of their scientists and regulatory teams," and that "the early movers are seeing real gains in how quickly they can work."

Two details matter for her request. The users named are scientists and regulatory teams, and the benefit Anthropic claims is speed of work among early movers. She should present it as Anthropic's statement. For specific cases, the guide shares how teams at Bluenote, Biomni, FutureHouse, and Novo Nordisk put AI to work.